`claude-opus-5-6` names Claude Opus 5.6 both on the first-party Claude API and on Claude Platform on AWS, and every other model ID is likewise shared between the two. Claude Platform on AWS adds no `anthropic.` prefix and uses no Bedrock-style ARN (Amazon Resource Name). The context window of each model, the limit on how much content it can work with in a request, is also the same size on both.